**Comparison: four kinds of work in the Softr connector for Claude**

The Softr connector links Claude to a workspace in Softr, an AI app builder. The table below sets three groups of its building tools side by side. Each row names tools that the connector includes.

| Kind of work | Tools |
|---|---|
| Applications | `create_application`, `create_page`, `add_application_user`, `configure_application_sign_up`, `configure_application_email_sender` |
| Custom code blocks | `create_vibe_coding_block`, `connect_vibe_coding_block_data_source`, `disconnect_vibe_coding_block_data_source` |
| Workflows | `create_workflow`, `add_node`, `add_branch_node`, `create_branch`, `delete_node` |

The application tools name apps, pages, users, sign-up and an email sender. The workflow tools are worded around nodes and branches instead, and workflows are Softr's multi-step automations.

Code blocks sit inside applications. A custom code block is code that Claude writes to extend a page, and it can be added to any page of a Softr app. Each version of a block is saved, which lets the user roll back to an earlier one. Two of the three code-block tools form a pair, one named for connecting a data source and the other for disconnecting it.

A fourth kind of work differs from the rest because it concerns the data itself rather than building something new. Day to day, Claude can work directly with the user's records through the connector. It can search them, filter them and aggregate them, and it can create or update them in bulk.